A dashboard that sums preserved-thinking mismatches will overstate the damage. Picture one conversation on Claude Mythos 5.2 whose system prompt was re-rendered early: the Claude API finds the same invalid thinking on request after request, and the total climbs although only one conversation broke. Production monitoring should instead react once, at the point where a given conversation first goes wrong. In practice that means keying the alert on the earliest `prefix_binding_mismatch` entry for each conversation.